A wedding-invitation designer renders guests' preview pages, and its developer wants an agent to compare how each template looks in three browser engines. She adds a step that upgrades the automation library and requests Firefox and Safari's engine, and the run fails to find a browser.

Claude Managed Agents (beta) covers part of this plan. Its cloud sandbox, an isolated Linux container on Anthropic-managed infrastructure, ships Playwright, a browser automation library, for both Python and Node.js. Chromium is the only browser provided for it; Firefox and WebKit are not installed, so the comparison cannot rely on pre-installed copies of them.

She should drop the upgrade step and have the agent use the pre-installed Playwright packages with Chromium. Installing another Playwright version makes it look for a browser build that is not present in the sandbox.